`webinar:write:poll`, `webinar:read:poll`, `webinar:update:poll` and `webinar:read:list_polls` are the Zoom granular OAuth scopes for creating a webinar poll, getting one, updating one and listing a webinar's polls, per the Zoom plugin's scopes reference in Anthropic's knowledge-work-plugins repository. Those four each come with `:admin` and `:master` variants. The "List past webinar poll results" endpoint differs: it shows `webinar:read:list_past_polls` and `webinar:read:list_past_polls:admin` only, and no `:master` variant is listed for it.